**Automatic OAuth for SSE MCP servers in Claude Code**

OAuth for an SSE (Server-Sent Events) MCP server is handled by Claude Code itself, so the plugin's entry for that Model Context Protocol server needs only `type` and `url`:

```json
{
  "hosted-service": {
    "type": "sse",
    "url": "https://mcp.example.com/sse"
  }
}
```

According to the plugin-dev mcp-integration reference, Claude Code prompts the user to authenticate on first use, opens the browser for the OAuth flow, stores the tokens securely and refreshes them automatically.